**Q: A bad session ID sent my client into an endless reconnect loop. I'd wrapped everything in `except anthropic.APIError` and retried. What's the right split for a Claude Managed Agents session with async tools, in Python?**

Re-raise four statuses and retry the rest. Anthropic's example client treats HTTP 400, 401, 403 and 404 as fatal:

```python
while True:
    try:
        with client.beta.sessions.events.stream(session.id) as stream:
            ...  # read history and stream; return when the turn is over
    except anthropic.APIError as error:
        if getattr(error, "status_code", None) in (400, 401, 403, 404):
            raise
    time.sleep(1)
```

The `getattr` default of `None` sends an error with no `status_code` down the retry path. `time.sleep(1)` sits outside the `except`, so it also runs when the stream closes without an error before the turn ends, which the server can do after several minutes with no event. Both cases lead to a fresh connection.